An explicit end of range has to accompany some Claude Platform reports grouped by project or project tag. Choosing a bucket size with `time_bucket_width`, even `1d`, triggers the requirement, and so does grouping by a further dimension like `model`. Leaving the end out in those cases returns a `400` error from the Usage and Cost Analytics API (beta `analytics-usage-cost-2026-08-24`). The parameter to supply is `ending_at`, which C# and Go name `EndingAt` and Java and PHP name `endingAt`.